**About the person or about the work: where Cowork context belongs**

Deciding where to put context in Claude Cowork comes down to what the context describes. Information about the user themselves belongs in global instructions, the brief Claude references in all sessions. Information about one stream of work, say a particular customer, a launch or a deliverable that comes around regularly, calls for a workspace dedicated to that stream. Cowork calls this workspace a project.